**What does a whole async tools conversation look like?**

*I get the pieces of async tools on the Messages API, sort of, but I keep losing track of the order. Could someone lay out the messages for a slow `run_tests` tool?*

In a typical case with `claude-opus-5-6`, `messages` ends up with five entries:

1. `user`: the task.
2. `assistant`: a `tool_use` block for `run_tests`.
3. `user`: a `tool_result` with `status: "running"`, called the running result.
4. `assistant`: text such as "The tests are running." plus a call to `wait`, the declared wait tool.
5. `user`: a result for `wait` and the final result with the test outcome.

The request you send right after the `run_tests` call contains only messages 1 to 3. The request sent when the tests finish contains all five, with the same `tools`. Async tools need Claude Opus 4.8 or a newer model.